**`add_vector` on a `VectorIndex` store**

`add_vector` is the method of the custom `VectorIndex` Python class that populates the vector store in the Claude Academy course "Claude with Google Cloud's Vertex AI". It is used in step three of the course's RAG (retrieval-augmented generation) flow. Each call receives an embedding (a numerical vector for a text chunk) and a dictionary that holds the chunk's original text under the key `"content"`.

```python
store = VectorIndex()

for embedding, chunk in zip(embeddings, chunks):
    store.add_vector(embedding, {"content": chunk})
```